**How a stored token is tied to its MCP server**

Tokens for MCP servers never appear in a Claude Managed Agents agent definition, which lists a server's name and URL with no auth. Authentication goes in a vault (beta), and a session picks it up by attaching the vault. Each stored OAuth credential records the address of the server it serves, for instance `https://mcp.slack.com/mcp`. In the Anthropic Java SDK that address is set with `mcpServerUrl` when the credential is built.

```java
var session = client.beta().sessions().create(SessionCreateParams.builder()
    .agent(agent.id())
    .environmentId(environment.id())
    .asyncTools(BetaManagedAgentsSessionAsyncToolsEnabledParams.builder().build())
    .addVaultId(vault.id()) // holds a credential built with .mcpServerUrl("https://mcp.slack.com/mcp")
    .build());
```